**What each message attribute on a turn span carries**

`gen_ai.input.messages` and `gen_ai.output.messages` split the content of a Claude Managed Agents turn span when the OpenTelemetry content mode is Full content, the mode that includes prompts and responses.

- `gen_ai.input.messages`: your messages and tool results, `system.message` events, and messages from other threads.
- `gen_ai.output.messages`: the agent's messages, tool uses, and tool results.

Tool results are in both lists, so either attribute can contain them.